`account-email-audit` is a skill in the Proxy Mail QA plugin from the Claude marketplace. It audits every account email that an app sends: the sign-up verification and its resend, the password reset, the sign-in code or magic link, the invite, and the email change. The skill triggers each of these emails in the app as part of the audit.